**The threat model inside `FIND_PROMPT`**

`FIND_PROMPT`, the prompt for the find step of the Claude Cookbook vulnerability detection agent, embeds the threat model that an earlier pipeline step produced. A threat model here is a document listing the target's entry points, trust boundaries and threats. The Python f-string inserts it through the `threat_model` variable, as this excerpt shows:

```python
FIND_PROMPT = f"""\
Find memory-safety bugs in the target source tree using the file tools
available to you.
## Threat model
Focus on the entry points and threats identified here; you do not need to
re-derive them.
{threat_model}
"""
```

The Claude Agent SDK agent thus concentrates on what was already identified.